An end customer's email address can't be stored as such on a Claude API user profile, since no field exists for it. A name can be stored, and if you supply one it should be the real-world name, or a company's legal name when known. Hashes cover the gaps. For the address, send `external_user_details.email_hash`. For a name you can't share, leave `name` out of the request and supply `external_user_details.name_hash`.